Priya inherits a mobile app that embeds video meetings, and a bug report mentions behavior that doesn't match the guidance her team has been following. Before debugging, she wants to know which release of the library that guidance was written against.

Her team uses the Zoom plugin for Claude, found under `partner-built/zoom-plugin` in the anthropics/knowledge-work-plugins repository. Its Meeting SDK skill includes an Android versioning and compatibility reference, which records the observed local package of the Zoom Meeting SDK for Android as `v6.7.5.37500`. The docs baseline is the Meeting SDK Android docs tree that was current when it was crawled. Priya can compare `v6.7.5.37500` with the version in her own build to see whether the app and the reference describe the same release.